People who want a custom widget on the Home Screen of an iPhone, an iPad, or an Android device can have one built by asking for it in the Claude app, once that app has been updated. Three plans had access at launch, Pro, Max, and Ultra, and the release was labeled a beta. Anthropic made the announcement on December 14, 2026, introducing Home Screen widgets made with Claude.